**`HookInput`**

`HookInput` is the union of all hook input types in the TypeScript Agent SDK, and it is the type of the first argument that a `HookCallback` receives. The union has one member per hook event, named after that event: `PreToolUseHookInput` for `PreToolUse`, `PostToolUseHookInput` for `PostToolUse`, `SessionStartHookInput` for `SessionStart`, and so on. All members extend `BaseHookInput`.

```typescript
function logTool(input: HookInput) {
  console.log(input.session_id); // from BaseHookInput
  if (input.hook_event_name === "PreToolUse") {
    console.log(input.tool_name); // from PreToolUseHookInput
  }
}
```